**Some private files on my site turned up in a Claude answer that used web search. If I put a password on them, they disappear right away, correct?**

Not right away. Content that already appears in Claude's web search results is removed eventually once it is password-protected, so expect a delay. Adding the password is still the correct move: confidential or private content on a site needs password protection so that only authorized users can access it. The same protection prevents that content from appearing in Claude outputs that rely on web search. It applies to all content types, so it covers whatever kind of files you're hosting.